When an organization's reviews and approvals cannot keep pace with the code that AI writes, one response is to involve Claude at every stage of the software development lifecycle (SDLC) instead of only at the coding step. Claude Academy teaches this approach in a course titled "The AI-native SDLC playbook", which is built around letting review and approval keep up with AI-written code.